**How a timestamp or UUID defeats prompt caching**

Claude API prompt caching is a prefix match, so any changed byte invalidates everything after it. A system prompt that includes `Date.now()` or a UUID differs on each call, and so does a request whose keys are ordered non-deterministically or whose tools keep changing. These causes are called silent invalidators. Their symptom is a zero in `response.usage.cache_read_input_tokens`, even after the seemingly same prefix has been sent several times.